An embedding model takes text as input and outputs a long list of numbers, and that list is the embedding. According to the Claude Academy course on Claude with Google Cloud's Vertex AI, each number in the list ranges from -1 to +1. The numbers represent different qualities or features of the input text. Inputs as varied as "I'm very happy today!", "That movie wasn't great" and "abcd" each become their own list.